**Q: Suppose my input fits the context window but input plus `max_tokens` doesn't. What happens on Claude Opus 5.6 compared with Claude Opus 4.1?**

Claude Opus 4.1 returns a 400 error in that case, unless you send the `model-context-window-exceeded-2025-08-26` beta header. Claude Opus 5.6 accepts the request as long as the input fits. If the response then fills the context window, it stops with the stop reason `model_context_window_exceeded`.

The signal therefore arrives on the response, so code migrated from Claude Opus 4.1 needs to check `stop_reason`. In the Python SDK:

```python
response = client.messages.create(...)

if response.stop_reason == "model_context_window_exceeded":
    # Handle context window limit appropriately
    pass
```